# Timeline of a recording session in the Zoom plugin's RTMS examples

The file `skills/rtms/examples/ai-integration.md`, titled AI Integration Patterns, belongs to the RTMS skill of the partner-built Zoom plugin in anthropics/knowledge-work-plugins. Its JavaScript examples for real-time sentiment analysis, gap-filled audio recording and multi-format transcript output all use `@zoom/rtms` and share one sequence. The audio recorder shows that sequence from start to finish.

**A webhook arrives.** `rtms.onWebhookEvent` delivers an `event` name and a `payload`. Only three events are handled: `meeting.rtms_started`, `webinar.rtms_started` and `session.rtms_started`. Any other event is ignored.

**The client and the file are created.** The handler calls `new rtms.Client()`, reads `payload.rtms_stream_id`, and opens `recordings/${streamId}.pcm` with `fs.createWriteStream`.

**The audio format is set.** `client.setAudioParams` receives `codec: 1` for L16 PCM, `sampleRate: 1` for 16 kHz, `channel: 1` for mono, `dataOpt: 1` for a mixed stream and `duration: 20` for 20 ms chunks.

**Callbacks are registered, then the client joins.** `client.join(payload)` comes after the handlers are in place.

**The client leaves.** The `client.onLeave` callback closes the PCM file with `audioStream.end()`.

With the gap-filling logic omitted, the outline is:

```javascript
import rtms from "@zoom/rtms";
import fs from 'fs';

const RTMS_EVENTS = ["meeting.rtms_started", "webinar.rtms_started", "session.rtms_started"];

rtms.onWebhookEvent(({ event, payload }) => {
  if (!RTMS_EVENTS.includes(event)) return;

  const client = new rtms.Client();
  const streamId = payload.rtms_stream_id;
  const audioStream = fs.createWriteStream(`recordings/${streamId}.pcm`);

  client.setAudioParams({ codec: 1, sampleRate: 1, channel: 1, dataOpt: 1, duration: 20 });

  client.onAudioData((buffer, timestamp, metadata) => {
    audioStream.write(buffer);
  });

  client.onLeave(() => {
    audioStream.end();
  });

  client.join(payload);
});
```